Seven Opus models can read a URL's content on Claude Platform, running from `claude-opus-4-5-20251101` through `claude-opus-4-6`, `claude-opus-4-7`, `claude-opus-4-8`, `claude-opus-5` and `claude-opus-5-5` to `claude-opus-5-6`. Four Sonnet models can as well: `claude-sonnet-4-6`, `claude-sonnet-5`, `claude-sonnet-5-5` and `claude-sonnet-5-6`. Two Haiku models, `claude-haiku-4-5-20251001` and `claude-haiku-5-5`, complete these three families. All thirteen are supported models for the web fetch tool, which retrieves webpages and PDF documents.